**Q:** My teammate and I see two different resume errors in Claude Desktop SSH sessions. Mine says resumed sessions need Amazon Bedrock's own address, and hers says a resumed session can only use it. Are these separate problems? And can we keep working before our admin fixes anything?

**A:** It's one error in two wordings. Yours is `Resumed sessions need Amazon Bedrock's own address, which isn't set on the host.` Before Claude Desktop 19.9903.0, the message starts `A resumed session can only use Amazon Bedrock's own address`, which is what your teammate sees.

You have two alternatives to applying a fix: start a new session, or resume the saved one in a terminal on the SSH host, where `claude --resume` is the command.